The lead-finder skill in Anthropic's Small Business plugin writes an Ideal Customer Profile in two parts, in the owner's language. The first describes the best customers, and the second gives the counter-pattern when it is clear. The template is:

```
Best customers look like:
  <industry or trade>, <size band>, <geography>
  usually found via <channel>
  first purchase is typically <product or service>

Worst customers look like:
  <the counter-pattern, when it's clear>
```